**Which model a Claude Code agent-team teammate runs on**

When an agent team in Claude Code spawns a teammate, the model is decided in one of two ways as of release 2.1.234. If the spawn names a model, the teammate uses it; otherwise the teammate takes the leader's model. This rule came in alongside the removal of a `/config` entry, the setting that had been called "Default teammate model".